Configure is an option in Claude Tag, the setup that adds Claude to a Slack workspace as a member. It appears under each of Claude's replies in Slack. Selecting Configure opens the settings for the channel, so any reply from Claude in that channel serves as an entry point to those settings.